Claude's memory import is a two-step procedure. In Step 1, the user copies a prompt that Anthropic provides and pastes it into a chat with any AI provider. In Step 2, the user copies the results of that chat and pastes them into Claude's memory settings. Claude then updates its memory, and Anthropic lists no further step after that.